An empty string in `instructions` is the recommended way to clear a Claude Tag Bundle's instructions through Update Bundle. A `null` in the JSON body clears them too, but some clients leave a `null` field out of the request, and an omitted field changes nothing. The Claude Tag API is in beta and available to Claude Enterprise organizations only.

```json
{"instructions": ""}
```